A budgeting bot for a European bike rental company needs to convert Claude Code costs into euros, and its author must know the starting unit before applying an exchange rate. In the Claude Code Analytics API, part of the Admin API, each entry of a record's `model_breakdown` array has an `estimated_cost` object. Its `currency` is always `USD`, and its `amount` is expressed in cents. A value of 113 means $1.13, so reading it as dollars inflates the figure a hundredfold. This Python line totals one record in dollars:

```python
dollars = sum(m["estimated_cost"]["amount"] for m in record["model_breakdown"]) / 100
```

The bot then applies its own dollar-to-euro rate to the result. Each `amount` covers one Claude model, and it is an estimate, so the bot's messages should label it as estimated.